**Q: I've been a front-end developer for years and my instinct is to spell out every technical detail. Is that the best way to prompt the Flint plugin?**

The Flint plugin's listing in the Claude plugin marketplace advises otherwise. For best results, it recommends describing your goals and intent rather than technical specifics, and it says that "Flint excels when given creative freedom." Flint's AI website builder takes on the design and implementation from your description.

There is still room for detailed input. You can provide code examples or reference materials, and you can state specific constraints when you have them, such as colors or layout preferences. A request might explain what a new page should accomplish and then add the colors it needs to use.